**Reading and comparing as a form of validation**

Nothing to execute, yet the draft still needs checking: many writing-oriented Agent Skills on Claude Platform are in that position. Claude can read a reference document, hold its draft up against it, revise where the two differ, and compare again. No script is involved at any point. The reference document, `STYLE_GUIDE.md` for instance, is the Skill's validator, so the "Run validator → fix errors → repeat" pattern applies to Skills without code as well as to Skills that run programs.